**Do Claude's search result blocks work on Bedrock or Foundry?**

*I was told citing your own content with `search_result` blocks only works on Anthropic's own API. We run on Amazon Bedrock, and a sister team uses Microsoft Foundry.*

Both teams can use them. Search result content blocks, which let Claude cite text you provide by its source and title, are available through the Messages API for all models on these platforms:

- Amazon Bedrock
- Amazon Bedrock (bedrock-runtime)
- Claude Models on Google Cloud (Google managed)
- Microsoft Foundry

The Messages API is the only listed route on these four, and Managed Agents isn't listed for search results there. The platforms that list both the Messages API and Managed Agents are the Claude API, Claude Platform on AWS, and Claude Models on Google Cloud (Anthropic managed).